A desktop support lead named Ingrid is fielding dozens of tickets about one pop-up. Her team scripted the Claude for Government connection address into each person's own Windows settings, under `HKEY_CURRENT_USER`, and staff keep asking whether to approve the **Apply settings from your organization?** window in Claude Desktop. She has been emailing instructions one by one.

The prompt appears when the bootstrap address, the setting that tells Claude Desktop where to reach Claude for Government, was entered in the app or set per user and the user hasn't yet clicked **Allow**.

To stop it across the fleet, Ingrid delivers the address through machine-wide device management. A system such as Intune, Configuration Manager, or Jamf pushes it as the `bootstrapUrl` key in a configuration profile. Where Claude Desktop is already running, users fully quit it, including from the system tray, and reopen it.